Imagine a research team that must stay within a budget on Claude Models on Google Cloud (Anthropic managed). If it shares a Google Cloud project with other teams, its project-level IAM roles reach all the workspaces there, and limiting one workspace leaves the others usable. Put the team in a Google Cloud project of its own, and apply a spend limit to the Anthropic organization belonging to that project.